**Before I flip our Managed Agents agent to fast mode, what do I need to check, and what's the actual setting?**

Check two things: the model and the cost. The agent's model has to support fast mode on Claude Managed Agents (beta), and fast mode is billed at premium pricing. The setting is `speed`, placed in the object form of `model` beside the model's `id`. Here is a Python agent on `claude-opus-5-5` with fast mode enabled:

```python
agent = client.beta.agents.create(
    name="Fast assistant",
    model={"id": "claude-opus-5-5", "speed": "fast"},
    system="You are a helpful assistant.",
)
```

A plain model ID string has nowhere to hold `speed`, so the object form is needed.